Players using a chess coaching app sometimes stare at a position for a quarter of an hour before asking their next question. The app sends a long system message of coaching principles, and the developer needs to know what becomes of it after such a pause.

Under prompt caching in the Claude Messages API, a cached system message can be evicted after more than 5 minutes without use. Keep `cache_control` on the system message as well as on the latest user turn, and the next request writes it back. In Python:

```python
system = [
    {
        "type": "text",
        "text": coaching_principles,
        "cache_control": {"type": "ephemeral"},
    }
]
```

The request following an eviction is a cache write for that text, and requests within the cache lifetime read it again. For longer gaps between user requests, a 1-hour cache duration is available in place of the default 5 minutes.